**Questions and answers: the tools and reference data of ICE Data Services**

*What is ICE Data Services in the context of Claude?*
It is a plugin in the Claude marketplace, meant for analyzing trade data and reference data on U.S. fixed income, which is to say bonds and similar debt securities.

*How many tools does the plugin provide?*
There are six. In the order that the marketplace listing gives them, they are `ids_query_trades`, `ids_get_reference_data`, `ids_describe_concept`, `ids_get_schema`, `ids_classify_trade_size` and `ids_compute`. The listing presents these tools by name only, without a description or parameters for each one.

*What pattern do the tool names follow?*
Each begins with `ids_` and continues with a verb. The verb "get" is used twice, in `ids_get_reference_data` and `ids_get_schema`. The verbs "query", "describe", "classify" and "compute" each appear once.

*What does reference data mean here?*
Reference data is information that describes a bond, as opposed to a record of someone buying or selling it. The ICE Data Services plugin can look up bond reference data, and two examples are named: coupon details and maturity dates.

*What are coupons and maturity dates?*
A coupon is the interest that a bond pays its holder. The maturity date is the day on which the bond's principal comes due. A user who wants to know when a given bond matures, or what its coupon terms are, is asking the plugin for a reference data lookup and not for a trade query.